Keeping a Zoom App's two simultaneous instances (main client and meeting) in sync requires a link that both sides open and a way to pass data across it. The receiving side handles the `onMessage` event and decodes it with `JSON.parse(event.payload)`, while the sending side passes an object with `type` and `data`. The `onConnect` event signals the connection. The partner-built Zoom plugin in Anthropic's knowledge-work-plugins repository implements this with the Zoom Apps SDK methods `zoomSdk.connect()` and `zoomSdk.postMessage()`.

```javascript
// Both instances
await zoomSdk.connect();

// Receiver
zoomSdk.addEventListener('onMessage', (event) => {
  const { type, data } = JSON.parse(event.payload);
});

// Sender
await zoomSdk.postMessage({ type: 'settings', data: mySettings });
```